**Q: Our developers authenticate Claude Code with an API key from Claude Console rather than signing in. What does it take for that to fall under the BAA?**

Zero data retention (ZDR) has to be enabled. Claude Code used with a Claude Console API key is eligible under Anthropic's Business Associate Agreement (BAA) only with ZDR, and ZDR is for qualified accounts. The HIPAA configuration, which a Primary Owner applies to Claude Code (local mode) and Cowork (local mode), is not a route to eligibility for Console API keys. That configuration does make Claude Code eligible in the terminal via Claude Enterprise sign-in and in the Code tab of Claude Desktop, so those are the alternatives for an organization without ZDR.